`rateLimits` and `RateLimits` are the member names for Claude's Rate Limits API, an Admin API feature, in the Anthropic TypeScript, PHP, C# and Go SDKs. Each language has an organization path and a workspace path.

```typescript
client.organization.rateLimits
client.organization.workspaces.rateLimits
```

```php
$client->organization->rateLimits
$client->organization->workspaces->rateLimits
```

C# and Go share one capitalized spelling:

```csharp
client.Organization.RateLimits
client.Organization.Workspaces.RateLimits
```

The first line of each pair reaches the organization's limits, and the second reaches workspace limits.